**Decision record: context reduction for a long-running research agent on Claude Mythos 5.2**

**Context.** Our research agent calls `claude-mythos-5-2` on the Claude API and sends thinking blocks back each turn. Claude Mythos 5.2 has preserved thinking, which brings a prefix check: each returned block is tested against the `system` prompt, `tools`, and messages that preceded it. Sessions grow long and we want to shorten them.

**Constraints.** A request fails the check if we modify `system`, `tools`, or an earlier message once Claude has produced a block after it. Omitting or repositioning a thinking block that lies between other thinking blocks fails it too. The damage runs forward only. An edit invalidates the thinking already sitting after it, while earlier thinking and anything Claude generates later remain valid.

**Options considered.**

- *Replace the oldest turns with our own summary and keep the newest turns intact.* Rejected. The kept turns come after the edit, so their thinking would be invalid. Trimming or collapsing old turns has the same defect.
- *Delete a few thinking blocks from the middle of the history.* Rejected, because leaving out a block between others fails the check.
- *Shorten the old turns ourselves and strip the thinking from the turns we keep.* Acceptable.
- *Let the API write the summary.* Acceptable.

**Decision.** We let the API write the summary. Removing the kept turns' thinking is our fallback when we must do the trimming in our own code.

**Out of scope.** The agent will later support pausing a session and reconstructing it from storage. Rebuilding a saved conversation is a separate cause of prefix check failures on preserved-thinking models and comes with its own fix, so it gets its own record.